**Adding a command-based MCP server with arguments and environment values**

To give Claude Code an MCP server that is launched as a command, describe the executable in `command`, list its arguments in the `args` array, put environment variables in the `env` object, and mark the configuration `"type":"stdio"`. Escape the JSON properly for your shell. The whole object then goes on one command line through `claude mcp add-json`, preceded by the server's name:

```bash
claude mcp add-json local-weather '{"type":"stdio","command":"/path/to/weather-cli","args":["--api-key","abc123"],"env":{"CACHE_DIR":"/tmp"}}'
```